Is there one switch that controls how memory is handled for raw media, or one per kind of media? Yuki, a computer vision researcher processing camera frames, screen shares and sound from Zoom sessions on Linux, needed the answer before starting the toolkit. The Zoom Video SDK for Linux uses three separate fields in `ZoomVideoSDKInitParams`, the struct passed to `initialize`: `videoRawDataMemoryMode` for video, `shareRawDataMemoryMode` for share, and `audioRawDataMemoryMode` for audio. All three have the type `ZoomVideoSDKRawDataMemoryMode`, as shown in the Linux API reference of the partner-built Zoom plugin's video-sdk skill. Because they are distinct fields, Yuki assigns each one, even when she wants the same mode for all three.

```cpp
void setModes(ZoomVideoSDKInitParams& params,
              ZoomVideoSDKRawDataMemoryMode mode) {
    params.videoRawDataMemoryMode = mode;
    params.shareRawDataMemoryMode = mode;
    params.audioRawDataMemoryMode = mode;
}
```